An internal dashboard at a game studio pulls data from Claude Platform's Compliance API. Its error handler searches the response text for the phrase "Missing required scopes" and shows an alert when it finds a match.

That check rests on wording that may be changed over time. The parts of a Compliance API error that belong to the API contract are the HTTP status code and the `error.type` value in the JSON body, so those are what code should branch on.

```python
def is_permission_problem(status_code, body):
    return status_code == 403 and body["error"]["type"] == "permission_error"
```

This Python function takes the status and the parsed JSON body and never reads `error.message`. The message still has a use. It is stable enough for the studio to paste into a runbook, where an on-call engineer can compare it with what appears in the logs.